**Q: Our Dependabot PRs have auto-merge enabled. Checks fail, Dependabot is listed, and PR Steward never shows up. What's stopping it?**

Auto-merge is stopping it. By default, Claude Code's PR Steward doesn't start by itself on a listed bot's pull request that has GitHub's auto-merge on, because GitHub could merge the fix before anyone reads it. A listed bot is one named in `bot_authors` in `.claude/skills/steward/SKILL.md`.

A person with write access can still start it on that pull request by commenting `@claude steward`. Doing so accepts the same risk: the fix can merge before any person has read it. Your GitHub branch rules decide whether the fix needs a review first, so check them before you comment.